The account manager at a code-review tool company is writing an email to two customers who each want to keep stored data in a bucket of their own. One runs on AWS and the other on Google Cloud. He asks the developer what details to request.

For a customer's own bucket under Enterprise Frontier Safeguards (EFS), in beta on Claude Platform, the company registers the bucket using details that the customer supplies. Both customers send a new bucket name and the region for that bucket. The account identifiers differ by cloud. The Amazon S3 customer sends their AWS account ID. The Google Cloud Storage customer sends two values, their Google Cloud project number and their project ID. The email should ask for a new bucket name explicitly, since the customer creates the bucket as part of the setup.